**Q: My assumption is that data prep takes just as long on every AI project, and that a tool like Claude Code only catches on with developers. Did Syracuse University find the same?**

Syracuse's results differed on both counts, according to Anthropic's case study of the university's Claude deployment. Data preparation time for AI projects fell between the first and second implementations: the first took three months, and the second took six weeks.

As for Claude Code, Anthropic reported that non-technical staff at Syracuse adopted it within one week of the pilot launch. One example was a classroom development specialist with no Python experience, who used Claude Code to prototype control system software.